A bug report landed on a developer of a crossword-construction app: "the stronger model's tips are coming through blank." The agent, on `claude-sonnet-5-6`, consults `claude-opus-5-6` mid-turn, and the log held only this content:

```json
[{"type": "redacted"}]
```

Nothing is broken. In Claude Managed Agents (beta), the advisor is a model that the session's primary thread can consult for strategic guidance, and Claude Opus 5.6 is a redacted advisor. The agent reads the full advice server-side, while every client surface shows that placeholder as the message content. Reading from a different surface will not reveal the text. The placeholder also travels in one direction only: clients cannot send `redacted` blocks themselves, and an event that contains one is rejected with a 400. The app should treat the block as a sign that advice was delivered and never include it in an event that it sends.